**Q: I'm fairly new to this. When a Claude request gets refused, does the Anthropic Python SDK have some kind of fallback? And what if the provider I call through doesn't offer one?**

Yes, and it covers both situations. Version 0.108.0 of the Anthropic Python SDK, released on 2026-06-09, added support for server-side fallbacks on refusal, meaning the fallback happens on the server side. The same release added a client-side fallbacks middleware, which does the job on the client side instead. That middleware is meant for API providers that do not support server-side fallbacks. Choose server-side fallbacks where your provider supports them, and use the middleware where it doesn't. Version 0.108.0 was also the release that added `claude-mythos-5` and `claude-fable-5`.